**Q: Scopes for Zoom Rooms device endpoints? Need to change the app version and remove a user device.**

These two calls have different options. For "Change Zoom Rooms app version", the granular OAuth scopes reference in the Zoom plugin (in Anthropic's knowledge-work-plugins repository) lists two variants. "Delete a Zoom Room user device" has a single entry, ending in `:admin`, with no `:master` counterpart.

```
Change Zoom Rooms app version:
  zoom_rooms:update:device_app_version:admin
  zoom_rooms:update:device_app_version:master

Delete a Zoom Room user device:
  zoom_rooms:delete:device:admin
```

Both endpoints belong to the Zoom Rooms Devices group. The version change is an `update` scope on `device_app_version`, while the removal is a `delete` scope on `device`.